Some programs make authentication optional or leave it off by default, so whether there is any authentication boundary at all is a matter of settings. For these, measurements are reported under two setups: the default one, and the one turning on the strongest authentication the program supports, called the boundary-maximizing configuration. The Early Reachability Audit in the Claude Security plugin for Claude Code requires this and records such a boundary as configuration-created.